**Questions and answers on Workato, Claude and sensitive business actions**

*What is Workato's connection to Claude?*
Workato is a software company whose product Workato Enterprise MCP provides managed connections, called MCP servers, between Claude and business systems. Its experience is described in an Anthropic case study.

*Why did Workato pick Claude?*
Performance and trust drove the selection. Adam Seligman, Workato's Chief Technology Officer, said of Claude, without naming a version: "It's one of the few models we trust to handle sensitive, enterprise-grade actions safely—especially with financial approval and working with our Workato Enterprise MCP servers." He also called it "exceptional at maintaining context across complex workflows."

*What finance and HR work do customers run this way?*
Finance teams validate invoice data and move approved transactions into their ERP system, saving hours of manual data entry. HR departments handle routine requests, including employee data lookups, onboarding steps and PTO approvals.

*What do enterprises require before agents touch such systems?*
The case study names audit trails, policy-driven access controls, and a way to manage hundreds of agent connections across business units.

*Do SaaS platforms face the same issues?*
Their challenges run in parallel. Building connectivity for agents pulls engineers away from the core product, and supporting multiple AI providers means constant adaptation. Workato powers SaaS platforms to make their products agent-ready for thousands of customers.

*What are Genies?*
Genies are Workato's own AI agents. The roadmap in the case study included enabling them both to consume MCP servers and to be exposed as MCP servers, so that specialized agents could be composed into complex workflows.